**Got `LanguageModelError.unsupportedGenerationGuide` after switching to a Claude model ID I declared myself. Cause?**

The model you chose doesn't list structured output among its capabilities, and you asked for a `@Generable` type with `generating:`. Claude for Foundation Models, the beta Swift package for Apple's Foundation Models framework on OS 27, has each `ClaudeModel` declare what it accepts. Structured output works only when that declaration includes it. When it doesn't, the package throws `LanguageModelError.unsupportedGenerationGuide` rather than silently degrading.

All of the compiled-in `ClaudeModel` constants, such as `.sonnet5`, include structured output, so they don't trigger this error. For an ID that isn't compiled in, you declare the capabilities yourself, so check what you declared for that model.